# How Cowork handles work that it can't complete

Two Claude Desktop releases from November 2026 changed what Cowork does when a file, a folder, a recording or a step runs into an obstacle. The outcomes differ, and each leaves its own signal.

**Attachments: the work continues.** On Windows, v6.28899.6 (2026-11-20) stopped attaching files encrypted with EFS (Encrypting File System) when they came from a local drive other than the app's data drive, or from some sync folders. The app reported that it couldn't attach the file. The message or scheduled task still went ahead without it, and Claude was informed.

**Connected folders: the work can wait.** On macOS and Linux, the same release kept connected folders closed for as long as the app couldn't open a folder that it has to check. Where file tools run on the person's computer, as in third-party deployments, tasks with a connected folder didn't start during that time. The error named the folder that needed fixing.

**Recordings: the person decides.** In v6.28899.2 (2026-11-19), Record a skill began to stop recording when the screen locked or the computer slept, and on Mac also when the person switched users. The recording then waited for a choice of Done or Discard, and after an hour it was discarded.

**Stopped steps: the reason is shown.** Also in v6.28899.2, a step that Auto mode stopped was labeled "Blocked" in its collapsed form. The line above a group of steps gave a count of them, and a blocked file or agent step opened to show why.